**When a call settled one question**

Some calls end with one question resolved, and a decision doc suits that outcome in place of meeting notes. To get one, stay in the thread under the call transcript and ask for a decision doc by name. Claude Tag, the @Claude participant in the channel, produces whatever document type is named and builds it from the same thread.